**MCP server connection failures in the Claude Agent SDK**

MCP servers, the Model Context Protocol processes and endpoints that supply external tools to an agent, don't always connect when configured in the Claude Agent SDK. The reasons vary. The server process might not be installed, the credentials might be invalid, or a remote server might be unreachable. The connection status of each server appears in the `system` message with subtype `init` that Claude Code emits at the start of each query, where `"failed"` and `"needs-auth"` mark servers that won't be usable.